**A conversation about migrating without an eval**

Two engineers maintain a Claude Opus 5.5 product whose harness edits earlier turns. Those edits break preserved thinking, the Claude API check that ties each `thinking` block to the conversation before it.

**Priya:** We have no eval for our model calls. Does the migration wait until we build one?

**Tomas:** It goes ahead, and the report states the gap prominently. The count of dropped blocks is already a measurement, and we can safely propose any fix that removes an edit. Most fixes alter how the history is carried and leave what Claude is told unchanged.

**Priya:** Which ones don't?

**Tomas:** There are three. One is swapping in a new compaction scheme. Another is deciding to drop thinking at a boundary. The third is changing what Claude is told or trusts, such as moving a file out of `system` or sending fewer reminders. Those need the eval, although a safety fix never waits for it.

**Priya:** What do we record before touching code?

**Tomas:** Two numbers from one test slice: the share of conversations that have at least one prefix break, and the turn where each of them breaks first. If we did have an eval score for today's harness, it would count as a clean baseline only when none of its runs hit a 400 from this check.

**Priya:** Chat and the background agent loop use one API key. Can they share a profile?

**Tomas:** No. They are separate traffic classes and therefore separate harnesses. We profile, fix and validate each one independently.